**Briefing: what the coding agent writes first for Canopy**

*Context.* Anthropic's riv2025-long-horizon-coding-agent-demo repository, built for the AWS re:Invent 2025 demo, is archived and provided as-is for reference. It contains a build plan, `prompts/canopy/BUILD_PLAN.md`, for a project management application called Canopy.

*The assignment.* In Phase 1, its first coding step, the agent must produce a set of Zod schemas exactly as the plan gives them, in `shared/src/schemas/`. Zod schemas define Canopy's API contract. The plan spells out seven files: `common.ts`, `project.ts`, `issue.ts`, `sprint.ts`, `board.ts`, `comment.ts` and `search.ts`. Three of them are summarized here.

*Projects (`project.ts`).* A new project needs a `name` between 1 and 100 characters and a `key` between 2 and 10 characters made only of uppercase letters. A `color` may be given, but only as a six-digit hex code.

```typescript
key: z.string().min(2).max(10).regex(/^[A-Z]+$/, 'Must be uppercase letters'),
color: z.string().regex(/^#[0-9A-Fa-f]{6}$/).optional(),
```

The complete `ProjectSchema` also carries a UUID `id`, an `issueCounter` starting at 0, an `isArchived` flag starting false and `settings` starting as `{}`.

*Comments (`comment.ts`).* `CreateCommentSchema` has two required fields, a UUID `issueId` and a `body` that cannot be empty. `CommentSchema` adds `id`, `authorId`, timestamps and `isEdited`, which defaults to false.

*Search (`search.ts`).* `SearchQuerySchema` requires non-empty text in `q` and accepts an optional `projectId`. The `type` is 'issues', 'projects' or 'all' and defaults to 'all', and `limit` runs from 1 to 50 with a default of 20. `SearchResultSchema` answers with a `total` and two arrays, `issues` and `projects`, which default to empty.